**Questions and answers for a small business considering the Melio plugin for Claude**

*Who is Melio for?*
According to its Claude marketplace listing, Melio serves small businesses and accounting firms in the U.S. It helps them with paying bills, getting paid, and managing cash flow. Melio is a Xero company and says that over 100,000 businesses trust it.

*What can be asked once Melio is connected to Claude?*
Questions are written in plain language. A bookkeeper might ask which bills are coming due, what the business has paid and who received it, or which payments are still waiting for approval.

*Where are pending approvals decided?*
They are decided in Melio. The chat can show which payments await approval, and the plugin lets the user open those pending approvals in Melio, where each is approved or declined.

*Can the plugin set how a vendor gets paid?*
Yes. Setting up how vendors receive payments is one of the listed capabilities.

*Which tools come with it?*
There are eleven:

```
melio_ap_query
melio_ap_show
melio_bills_manage
melio_bills_upload
melio_delivery_methods_manage
melio_knowledge_base
melio_organizations
melio_payments_pay
melio_payments_pay_batch
melio_payments_review
melio_vendors_manage
```

Three of those names start with `melio_payments_`, two with `melio_bills_`, and two with `melio_ap_`.